**Q: We run Claude Code behind a Claude apps gateway and the default models changed after an update. How do we stay on the older Opus and Sonnet?**

Claude Code 2.1.352 (December 17, 2026) updated the model defaults for the Claude apps gateway. To stay on an older version, set the variable for the model family in question:

- `ANTHROPIC_DEFAULT_OPUS_MODEL` for an older Opus
- `ANTHROPIC_DEFAULT_SONNET_MODEL` for an older Sonnet

The same release also improved the `/model` command behind a Claude apps gateway, so that it shows the Opus, Sonnet and Haiku versions that the gateway offers. Open `/model` to see which versions your gateway has available.